**`$.tool.register` traits and `tool.run` answers**

`$.tool.register` is how a mod (plugin code extending Claude Code) registers a tool. Claude Code 2.1.333 (November 30, 2026) added traits for such tools: read-only, concurrency-safe, destructive, runs code, a search hint, a when-to-use line and a display title. The release also added two fields to a mod's `tool.run` answer: `content`, which gives Claude text and image blocks for a tool call, and `isEnd`, which ends the turn after it.